Marcus notices that the "joined" handler in his Windows note-taking bot runs while the call is still connecting, and that his cleanup also runs when a join attempt fails. He wonders whether he broke something.

Both behaviors are how the `MeetingServiceEventListener` template is written in the Windows Meeting SDK reference of the partner-built Zoom plugin (Anthropic's knowledge-work-plugins repository). `onMeetingJoined` fires on `MEETING_STATUS_CONNECTING`, `onInMeetingCallback` fires on `MEETING_STATUS_INMEETING`, and `onMeetingEnded` fires on both `MEETING_STATUS_FAILED` and `MEETING_STATUS_ENDED`. A failure also logs the `iResult` code:

```cpp
case MEETING_STATUS_FAILED:
    std::cerr << "Meeting status: FAILED (code: " << iResult << ")" << std::endl;
    if (onMeetingEnded) onMeetingEnded();
    break;
```

Work meant for the moment the status reads in-meeting belongs in the in-meeting callback. Since the ended callback takes no arguments, it cannot itself tell a failure from a normal ending; the logged status line and code show which occurred.